A lead engineer at a small healthcare-scheduling startup is asked by the CEO why the first automation project is so modest, when the team could aim at something central to the business.

One answer comes from Anthropic's November 2025 article "Building AI agents for startups". It treats starter deployments of AI agents, meaning systems that handle business processes on their own under human oversight, as a way for the team to learn. According to Anthropic, these early projects teach the team three things: how agents work, where they struggle, and how to integrate them effectively, all without mission-critical pressure. The article calls this the foundation for more ambitious applications, the ones where getting it right matters more and oversight is harder. The engineer can explain that the modest project is where the team gathers the experience the harder one will need.